Days of iteration shrank to one pass for some systems, going by what early testers reported. The model that they were testing was Claude Fable 5. The observation comes from those testers' experience, and it relates to a particular kind of work: complex problems with a good specification. For such problems, the improvement of Claude Fable 5 over Claude Opus 4.8 is named first-shot correctness.